Inside a nightly job that summarizes warehouse incident reports, a Python developer mints a temporary token at startup and then uses it a few lines later in the same process. A reviewer asks whether the extra step buys anything.

On Claude Platform on AWS it usually does not. A short-term API key is generated from AWS credentials, so a process able to generate one locally already has what it needs for SigV4 (AWS Signature Version 4 request signing). SigV4 authentication is usually the simpler choice there. The job can drop the token and let the beta Python client sign requests through the default AWS credential provider chain, which it uses when no credential arguments are passed and `ANTHROPIC_AWS_API_KEY` is unset:

```python
from anthropic import AnthropicAWS

client = AnthropicAWS(aws_region="us-west-2")
```

Short-term keys fit a different layout, where the process making API calls is separate from the process that holds the AWS credentials.